A macOS app that joins or starts Zoom meetings through the Meeting SDK should not hold the SDK secret. What the app receives is a signature from the backend, and this is true whether the user joins as an attendee or starts as a host. Keeping the secret off the client is the first of three guardrails in the macOS Join/Start Pattern, an example in the Meeting SDK skill of the Zoom plugin for Claude in anthropics/knowledge-work-plugins.